Hana is tidying the list of enterprise applications in her school district's Microsoft tenant and finds an entry mentioning Claude. Before keeping it, she wants to be sure it really is Anthropic's.

Anthropic publishes a single multi-tenant application in Microsoft Entra ID for the Claude Office add-ins. Both the admin consent link and Nested App Authentication (where the Office host brokers the Microsoft Graph token into the add-in) use it. Hana should confirm that the entry matches these values:

- Display name: Claude for Office
- Application (client) ID: `c2995f31-11e7-4882-b7a7-ef9def0a0266`
- Publisher: Anthropic, PBC (verified publisher)
- Supported account types: accounts in any organizational directory

The same four values are what an administrator should check on the consent prompt when reviewing it.